Claude Platform on AWS and the Claude API are the platforms that support Claude Managed Agents, and each lists the feature with beta status. The Claude Console agent builder, the visual interface for creating and configuring these agents, is likewise in beta on every model, so no supported model offers it at a different status.